**Q: My understanding is that I pick what Claude can access when I sign in to AnythingMCP, and that I can take something away later without setting up the connection again. Have I got that right?**

Yes. AnythingMCP is a Claude marketplace plugin that turns business APIs into MCP tools, which are tools Claude can use. According to its listing, during sign-in you choose exactly which MCP servers Claude may reach. That choice isn't fixed: you can change it or revoke the access at any time, and no reconnect is needed. A server that you allowed at sign-in can be withdrawn later while the connection stays as it is.